The McAfee listing in the Claude marketplace on claude.com provides three tools. Their names are `check_email_for_scam`, `check_text_for_scam` and `check_website_url`. Together they are the tools McAfee offers for its scam detection in Claude, which the listing describes as real-time and as covering suspicious emails, texts, social messages and links.